**Can I swap the system prompt or tools halfway through a run?**

*Since the tool runner resends the full history each time anyway, I figured I could change `system` or `tools` between turns. This is the Anthropic Python SDK.*

Resending the full history isn't the default. `client.beta.messages.tool_runner()` keeps its conversation in a message thread unless you say otherwise, and in that mode `system` and `tools` cannot change during a run.

Passing `thread=False` makes the runner send the whole history with every request. Creating the runner this way is also the condition for changing `system` or `tools` during the run:

```python
runner = client.beta.messages.tool_runner(
    max_tokens=1024,
    model="claude-sonnet-5-6",
    tools=[sum],
    messages=[{"role": "user", "content": "What is 9 + 10?"}],
    thread=False,
)
```

In this example, `sum` is a function decorated with `@beta_tool`.